A `rejected` finding in CI for the Anthropic Terraform provider can be an error legitimately moved from apply to plan. The check never runs an apply, so it has no way to see that the apply was already failing on the base branch. With no allowlist and no awareness of REVIEW.md's two allowed cases (moved errors and breaks with a state migration), it frequently fails on them. Red therefore does not prove a break, and green does not prove that a case's conditions are met. The check in question is the `breaking-changes` job.